**Trademark mode output of infringement-triage**

The trademark mode of the infringement-triage skill (ip-legal plugin, anthropics/claude-for-legal) produces three things. First comes a factors table showing what cuts each way between the senior party and the accused. Second is a conclusion line stating that the result is "not a finding". The output then ends with a routing suggestion measured against the enforcement posture in the practice profile, the plugin's configuration file, where that posture is stated as aggressive, measured or conservative.